To manage payroll records from Claude, a user needs a route to the system that holds them. For companies, employees, contractors, payrolls, tax parameters, filings, payments and embedded UI components on Check's US payroll platform, that route is the Check Payroll API. The server that links Claude to this API is listed in the Claude marketplace under the name Check.